# Checking which keys and buckets a Google Cloud project uses for Claude

Mariam has just taken over cloud operations at a logistics company. Her team runs Claude on Google Cloud's Agent Platform, and her predecessor left no notes. She wants to see which encryption keys and storage buckets are set for their Google Cloud project, and how things stand in each region.

The beta Claude API has a read endpoint for this, named "Get Google-Managed Project Data Controls":

```
GET /v1/organizations/providers/google/projects/{project_number}/data_controls
```

Mariam replaces `{project_number}` with her project's number and sends the request. The endpoint returns that Google Cloud project's encryption keys and storage buckets for Claude on Google Cloud's Agent Platform, with each region's status. That covers both of her questions: what is set, and the state of every region. If she later wants to change a key or bucket, a `POST` to the same path does that.